An agent on self-hosted Claude Managed Agents may answer a message while its tool call hangs without finishing. On the Docker Compose stack, the likely explanation is that no worker is polling the environment. A worker is the component that runs a session's sandbox container, and without one the tool call waits. The workers' log is read under the name `sandbox`:

```bash
docker compose logs sandbox
```